# How a host discovers and loads an MCP App

An MCP App is interactive UI, such as a chart or a map, that an MCP server shows inside a Claude conversation. On the server it has two parts: a resource with a `ui://` URI whose content is HTML, and metadata on a tool that points at that resource. A host, meaning the application connected to the server, links the two through two standard MCP methods.

Discovery happens in `tools/list`. The host looks at the `_meta` object on the tool and finds the URI of the UI. In JavaScript, the `registerAppTool` helper from the MCP Apps SDK (`@modelcontextprotocol/ext-apps`, version 1.7.5 here) takes that link in the tool's definition:

```js
_meta: { ui: { resourceUri: DICE_UI } }, // DICE_UI is 'ui://quickstart/dice'
```

The helper publishes the URI twice, once nested under `_meta.ui.resourceUri` and once under a legacy flat key named `ui/resourceUri`. The listed tool therefore ends like this:

```text
"_meta":{"ui":{"resourceUri":"ui://quickstart/dice"},"ui/resourceUri":"ui://quickstart/dice"}
```

Loading happens in `resources/read`. The host asks for the URI it found, and the server answers with a `contents` entry that repeats the URI, declares the MCP App MIME type `text/html;profile=mcp-app`, and carries the page's HTML in `text`. The host renders that HTML in a sandboxed frame.

Neither request needs a host in order to be answered, so a developer can send both with `curl` to a server running locally and read the responses directly. Rendering is a separate matter, because it requires a host that supports MCP Apps, and the Claude desktop app is one. Claude Code is a text-only client of the same server: it calls the tool as text and displays no UI.